**Using a family name in `behavesAs`**

In Claude Desktop on third-party (3P), mapping an alias to a Claude model with `behavesAs` takes a full model ID. A family name like `sonnet` won't do, so the entry should read like this:

```json
{ "name": "acme-claude-sonnet", "behavesAs": "claude-sonnet-5" }
```

A value that isn't a model ID shows up in the `.zip` file exported from **Help > Troubleshooting > Generate Diagnostic Report**. In `managed-config.txt`, the `Parse errors` part lists `behavesAs dropped: not an accepted value`.